At a payments company, analyst Dele wants an agent to look over suspicious transactions while a person stays involved in the decisions. He also wants search code his engineers can copy into their own project instead of writing it from scratch.

`CMA_with_mongodb_atlas.ipynb`, one of the Claude Managed Agents cookbooks, covers both. It presents four retrieval patterns as liftable building blocks, meaning pieces that can be taken out and reused: vector, full-text, hybrid and graph. It also builds an end-to-end human-in-the-loop fraud-review agent, with MongoDB Atlas as the system of record and the audit backbone. The agent records decisions and an append-only audit trail in the same cluster, and it pauses on risky cases through the `requires_action` gate. Dele's engineers can reuse the four patterns separately or study the fraud-review agent as a full example of the Managed Agents hosted runtime working with Atlas.